**`url_not_allowed`: host check under `limited` networking**

`url_not_allowed` signals a host mismatch in Claude Managed Agents. Since October 7, 2026, an agent running in a cloud environment with `limited` networking has received this error result whenever `web_fetch` targets a URL whose host the environment's `allowed_hosts` list does not match. The remedy is to add the host to `allowed_hosts`. That step has a side effect worth weighing: the host then becomes reachable from the sandbox as well as from the tool.